# How to Set Up Claude Duet (Research Preview)

Claude Duet is a proactive agent that works from the context in your Claude account and in the apps you connect. If your account does not have access yet, join the waitlist. Eligibility depends on your plan and your country. Once you have access, follow these steps.

1. **Get the app.** Claude Duet is a standalone app for iOS and Android. When your turn comes, open the invitation email on your phone and follow the setup steps for iPhone or Android. Sign in with the Claude account you already use. On a computer, you can open it on the web at claude.ai.

2. **Connect your tools.** Apps that you have already connected in Claude are usable by Claude Duet. Begin with email and calendar, then add the apps where your work lives, such as Google Drive, HubSpot, QuickBooks or Docusign. You manage access in your Claude settings.

3. **Turn on notifications.** Claude Duet runs on its own computer in the cloud and can keep working after you close the app. Notifications let it reach you on your phone when something is ready or needs you.

4. **Check what it knows.** With your tools connected, confirm that Claude Duet can reach the right information and is aligned with your priorities. Two useful questions are:
   - "What do you know about me and my work?"
   - "Based on my last few weeks of work, what do you think my priorities are?"

   Correct whatever is wrong in the answers, and fill in any gaps that might help it going forward.